A Compliance Access Key, created in claude.ai for the Claude Compliance API, has no built-in expiry and does not lapse on its own. Deleting it ends its access, and the deletion applies to the next request made with the key. A Console Admin API key behaves the same way when deleted. Neither key type gets a grace period, so anything that still depends on the key should be moved to a replacement beforehand.